A cycling-route planner runs a Claude Managed Agents agent that searches for trail closures. The developer added the county parks site to `allowed_domains` on the agent's `web_search` tool, yet no result from that site ever shows up.

The organization's own settings are the next place to look. The release notes of October 20, 2026 reported that Managed Agents sessions follow the web search settings on the Claude Console's **Capabilities** page: the **Allow web search** setting since October 6, and the web search domain restrictions since October 14.

An agent receives only the results that two filters allow: the organization's domain restrictions, and the `allowed_domains` or `blocked_domains` list on its `web_search` tool. If the organization's restrictions exclude the parks site, editing the agent won't help. The fix is at platform.claude.com/settings/capabilities, where the domain restrictions and **Allow web search** are set.